**How a failed authorization reaches your app (Claude Platform OAuth, beta)**

When an authorization fails and `auth.claude.com` sends the browser back to your app, the failure is described in the query string of your redirect URI. A Claude Platform OAuth callback handler therefore reads four parameters from the URL: `error`, `error_description`, `state`, and `iss`. Handling written for RFC 6749, the OAuth 2.0 standard, covers every redirect error code but one. The handler needs an extra case for the nonstandard code `user_profile_already_linked`.